**Q: Tempted to max out Claude Opus 5.5 at `xhigh` for our nightly repo jobs. What did going up from `high` get in testing, and how much should I trust it?**

On Anthropic's internal agentic-coding benchmark (370 repository tasks graded by their own tests), Claude Opus 5.5 with no advisor model solved 88.4% of attempts at `high` effort and 91.1% at `xhigh`. Cost per attempt rose from $1.38 USD to $4.11 USD. That is 2.7 points for roughly three times the spend.

The two figures do not rest on equal evidence. The `high` result comes from five attempts per task. The `xhigh` result comes from one attempt per task, and only 369 of the 370 tasks were scored because one failed a setup check. Both ran September 19 to 20, 2026.